**Worked example: checking a change against the single agent loop kit's rules**

Suppose Claude has edited a script in `skill/scripts/` in a copy of the single agent loop kit (GitHub repository anthropics/single-agent-loop-kit) and is preparing a pull request. The kit's `CLAUDE.md`, which sets Claude's rules for changes, gives it four things to check.

*Dependencies.* The draft imports a third-party package. Claude removes it, because scripts in that directory must stay dependency-free: the skill is copied alone into other repositories.

*Model ids and prices.* The draft also hard-codes a model id and a price. Neither is allowed in the kit's code or docs. Claude rewrites the script so that the model comes from `KIT_MODEL`, and it drops the price, since prices are arguments to `compare.py`. Only a record of a run, which consists of an example's results and its write-up, names a model, and it gives the public model id behind its numbers.

*Tests.* Before saying the change works, Claude runs:

```
python3 -m unittest discover tests
```

*Reporting.* No real model was called in this case, so the pull request states that the change was only checked offline, and "What has run on a real model" in `README.md` must remain accurate. Had there been a new live run, it would go in `examples/support-desk/example-run/` with the results exactly as they came out, including the bad ones.